**If I add agent identity to an MCP entry in self-hosted Claude Managed Agents, can `Authorization` keep carrying what it carries today? The backend team won't change how they read the vault credential.**

It can, if you use `agent_token_header` rather than `auth`:

```yaml
mcp_servers:
  - type: url
    name: tickets
    url: https://mcp-gateway.example.com/tickets
    agent_token_header:
      audience: https://mcp-gateway.example.com
```

The vault credential stays in `Authorization`, just as it does for an entry with neither field. The agent token, the short-lived JWT that names the agent, travels separately in an `Agent-Identity-Token` header, with no `Bearer` prefix in front of it. The `auth` field wouldn't suit you, because it puts the token in `Authorization` in place of the vault credential.